No application code is needed to produce a few test spans for a new OpenTelemetry destination. In the Claude Console, switch to a workspace that the destination covers, open playground at `https://platform.claude.com/playground`, and send a Messages API request. Then move to your observability platform and pick out what the Claude API delivered for that request. The filter that does it is `service.name` = `claude-platform`.